**Waiting for an unused key to lapse**

A regional theater company's ticketing developer also maintains a small script that keeps Claude membership in step with the staff roster. The script has run on a new secret for a week with every call succeeding. He leaves the old secret alone, assuming that it will stop working by itself.

It won't lapse. The company has a Claude Enterprise organization, so the old secret is an Enterprise Admin API key, the credential that programs use to manage that kind of organization, and it doesn't expire. Finishing the replacement means deleting it.

An Enterprise Admin API key is deleted on the API settings page in claude.ai, at https://claude.ai/admin-settings/api-access. In the menus, that page is **API** under **Organization settings**. The Claude Console's Admin keys page is the wrong place for this key, because that page is where Console Admin API keys are deleted.